Monday mornings are busy for Samir, who handles daily operations at a tea company's Shopify store. He checks the weekend's orders, looks over who bought, corrects stock counts, sets up a promotion and reports on how the store did.

The Shopify plugin for Claude lists tools named for each of those jobs on its Claude marketplace page:

- Orders: `list-orders` and `get-order`
- Customers: `list-customers`
- Inventory: `get-inventory-levels` and `set-inventory`
- Discounts: `create-discount`
- Analytics: `run-analytics-query`

These seven tools line up with what the listing says owners of an existing store can do once they connect it: manage inventory across locations, create discount codes, review orders and customer details, and pull analytics on the store's performance. Samir's stock correction, for example, corresponds to the pair of inventory tools.